`ANTHROPIC_CUSTOM_HEADERS` is an environment variable that makes Claude Code add extra HTTP headers to every API request. In an LLM gateway rollout it is a conditional variable, outside the usual pair of base URL and credential. An administrator includes it when the gateway requires a tenant header or a routing header on each request.